**Security-minded lead here. Letting admins bypass the Claude IP allowlist for its own settings page sounds like a hole. Should we leave that off?**

Anthropic recommends turning it on. The IP allowlist (beta) has a checkbox labeled **Allow admins to access this settings page from any IP address** in the Claude Console, and **Allow owners to access this settings page from any IP address** in claude.ai. With it selected, an admin (an owner in claude.ai) can repair the list from anywhere, and from a disallowed address they can reach only the allowlist settings.

Your concern is the real tradeoff: an attacker who compromises an admin's or owner's session could update the allowlist from a remote location. Without the checkbox, though, blocked admins or owners can't fix the list from an unlisted address.